Access Transparency on Claude Platform records human access to an organization's covered content by Anthropic personnel, and it does not record what the organization does itself. The organization's API calls, its admin actions and its Compliance API reads fall outside the feature. Those are covered by the standard event types of the Compliance API Activity Feed, the same feed that carries Access Transparency's `anthropic_access` activities.